The use-case-triage skill in Anthropic's privacy-legal plugin (claude-for-legal repository) addresses vendor data flows in its privacy policy conflict check. When a policy says "we don't sell or share data with third parties" and the proposed activity passes data to a vendor for the vendor's own purposes, the skill lists this as a common conflict. Claude is told to research whether the flow falls within a regulated "sale," "share," or other disclosure category, and to do so under each applicable regime.